# From one agent to a team

In the fictional incident behind Anthropic's Ship Your First Managed Agent workshop, three on-call pages fire across three services within half an hour. Inventory and checkout are slow and cart is throwing errors, and nobody yet knows whether the cause is shared. The workshop's premise is that one agent can work one page, while three pages at once need a team. Part 2, titled multiagent, builds that team on Claude Managed Agents.

The change begins with one prompt to Claude Code, "give it a team of investigators". Claude Code creates a second agent, the investigator, and places it on the roster of the first agent, the incident commander. In a new session, the participant says, "Three pages are open. Run the incident."

The commander responds by opening one thread per page. A thread here is an investigator at work on a single page. What the threads hold separately and what they hold in common divides as follows. Each has its own context and its own model setting. All of them share one container. The custom tool calls that investigators make arrive on the same event stream as the commander's calls. Once the investigators report back, the commander compares their root causes, which addresses the opening question of one problem or three.

Part 2 closes with a demonstration of a limit. The participant starts one more session and gives it the same three pages. That session starts from zero and does all the work again, because at this stage sessions share nothing with each other. Part 3 of the workshop removes the limit by adding memory stores.